**Our capacity plan has two budgets: normal rate limits and the separate limits for 1M-context requests. Is that split still right?**

It's out of date. On March 13, 2026, Anthropic removed the dedicated 1M rate limits for all supported models. Your standard account rate limits on the Claude API now apply across every context length.

In practice, a short request and a request that uses most of the 1M token context window fall under the same standard account limits. Drop the separate long-context line from your plan and size all traffic against the standard limits.